**Field reference: the `github_repository` resource as a source of skills**

Creating a Claude Managed Agents session (beta, header `managed-agents-2026-04-01`) with a `github_repository` entry in `resources` mounts the repository in the cloud sandbox and loads the skills in its root `.claude/skills` directory. The Python SDK request looks like this, where `client` is an `anthropic.Anthropic()` instance and `agent` and `environment` already exist:

```python
session = client.beta.sessions.create(
    agent=agent.id,
    environment_id=environment.id,
    resources=[
        {
            "type": "github_repository",
            "url": "https://github.com/org/repo",
            "mount_path": "/workspace/repo",
            "authorization_token": "ghp_your_github_token",
        },
    ],
)
```

Three fields shape the outcome.

| Field (Python) | Other SDK spellings | Effect |
| --- | --- | --- |
| `mount_path` | Java, PHP: `mountPath`; C#, Go: `MountPath` | It sets where the repository appears. It is optional and defaults to `/workspace/<repo-name>`. |
| `authorization_token` | Java, PHP: `authorizationToken`; C#, Go: `AuthorizationToken` | It must have access to the repository when the repository is private. |
| `checkout` | C#, Go: `Checkout` | It selects the branch or commit whose skills are discovered. |

In the request above, `mount_path` could be dropped without changing anything, because the default for a repository called `repo` is already `/workspace/repo`.

The token is nothing specific to skills. It comes from the same personal access token flow as any other repository mount.

No `checkout` appears in the example, so the skills come from the repository's default branch. Discovery always mirrors the checked-out state: a resource that names a branch or commit gets the skills as they exist there.

Two limits apply. Self-hosted sandboxes don't support this resource, and because repository skills load as unreviewed agent instructions, the `url` should point only at a repository you trust.